**A reconnect trick that stopped working**

During a long Claude Code session, Farid's company updated its policy and blocked a server he used for internal build logs. He remembers getting past a similar block by opening `/mcp` and selecting **Reconnect**, but this time Claude Code refuses:

```text
MCP server <name> is blocked by enterprise managed policy
```

His memory matches older versions. Before Claude Code v2.1.257, **Reconnect** and re-enable in `/mcp` could connect an MCP (Model Context Protocol) server that a mid-session policy update had blocked. From v2.1.257, Claude Code refuses to connect a server that a restricting setting blocks, whether he reconnects it or turns it back on after disabling it.

Farid checks his user and project settings files for a blocking setting. Finding none, he asks his administrator which managed setting blocks the server.